An ordinary Messages request in C# can switch on the Claude API's memory tool while staying on `client.Messages.*`, because the tool is offered on the non-beta endpoint. What changes is the `Tools` property of the request, which receives one `ToolUnion` entry. The object placed inside that wrapper is an instance of the SDK's memory tool class, `MemoryTool20250818`.

```csharp
Tools = [new ToolUnion(new MemoryTool20250818())]
```